A live sales-assistant widget routes incoming agent events by splitting each type string at the dot. After the developer turned on streamed previews, the router began failing on names that contain no dot.

Those names are the event deltas of Claude Managed Agents (beta), previews sent on streams that opt in with `event_deltas`. Persisted event types follow `{domain}.{action}`, as in `agent.message`, and the two delta types are the exception.

`event_start` says that a previewed event has started generating. It carries the upcoming event's `type` and `id` (`Type` and `ID` in C# and Go). `event_delta` carries incremental content for a previewed event, identified by `event_id` (Java: `eventId`; PHP: `eventID`; C#, Go: `EventID`).

The router should match both names before splitting. It can open a placeholder on `event_start` and add content by `event_id`. Both types are stream-only and never persisted.